**Plugin hook rejected for using `${user_config.*}`**

*I maintain a Claude Code plugin whose hook command interpolates a `${user_config.*}` value straight into a shell string. It used to run, and now it's refused. How do I pass the option in?*

Claude Code 2.1.207 (July 11, 2026) began rejecting `${user_config.*}` in shell-form commands as a shell-injection fix. The rejection covered plugin hooks, plugin monitors and MCP headersHelper commands. The replacement depends on which one you have:

- For hooks, switch to exec form, which uses an `args` array, or use `$CLAUDE_PLUGIN_OPTION_<KEY>`.
- For monitors and headersHelper, have the script read the value itself, either from a config file or from the server's `env` block.

Since yours is a hook, either of the first two routes fixes it.